**The Connectors API and Compliance Access Keys**

The Connectors API is the Admin API surface for an organization's connectors and its members' requests for connectors. It sits outside the Compliance API. While the Compliance API is on, though, a Compliance Access Key with `read:compliance_org_data` can call its read endpoints directly. The API is in beta for Claude Enterprise organizations, requires the `anthropic-beta: ce-connectors-2026-09-16` header, and isn't available where HIPAA readiness is enabled.